Omar's Rust travel assistant runs one lookup and stops, even when a question needs several in a row. He wants it to keep going, but not forever.

The Rust client in the official Model Context Protocol (MCP) tutorial (version 2026-07-28) uses a bounded loop. It keeps calling tools until a Claude API response has no `tool_use` block (a request to run a tool), for at most `MAX_TOOL_TURNS` iterations. Here `content` holds the response's blocks and the `block_type` helper returns each block's `type`:

```rust
for _ in 0..MAX_TOOL_TURNS {
    let mut tool_uses = Vec::new();
    for block in &content {
        match block_type(block) {
            "text" => {
                if let Some(text) = block.get("text").and_then(Value::as_str) {
                    final_text.push(text.to_string());
                }
            }
            "tool_use" => tool_uses.push(block.clone()),
            _ => {}
        }
    }

    if tool_uses.is_empty() {
        return Ok(final_text.join("\n"));
    }
    // execute the tools here
}
```

Text goes into the final output, `tool_use` blocks are collected for execution, and other types are ignored. With no `tool_use` left, the joined text is returned.